An operations head at a retailer wants to switch everyone off claude.ai on a Friday and onto the company's own cloud setup on Monday. Anthropic recommends a different approach for moving from Claude Enterprise to Claude Desktop on 3P, the desktop app running on a third-party provider.

The recommendation is to move in waves, one set of users at a time, with an overlap period when both products run. The plan needs a clear cutoff date, and each user gets a short checklist to finish before moving. claude.ai should stay available until the last wave has imported its history.

The move has five phases:

1. Plan for migration.
2. Set up the new environment.
3. Prepare existing users.
4. Run a pilot, then move in waves.
5. Wind down Claude Enterprise.